To tell whether Docker is repeatedly restarting a runner in a Claude Code self-hosted environment (public beta, Team and Enterprise plans), watch the container's restart count, since a rising value shows exactly that. Put the container's name in place of `<container>`:

```bash
docker inspect --format '{{.RestartCount}}' <container>
```

Between those restarts, the delay grows up to a ceiling for a container that keeps exiting. Docker and Docker Compose supply that growing wait when the container is configured with `restart: always`.